**Why did a built-in tool run without my client seeing it?**

A built-in tool call on Claude Managed Agents (beta) can execute unseen when the server evaluates it as safe, which is how the `auto` permission policy works. Code ported from the Claude Agent SDK's `PreToolUse` or `PostToolUse` hooks would miss those calls. Custom tools don't have this gap, since each call reaches the client as an `agent.custom_tool_use` event where the hook logic can live. To review every built-in call as well, use `permission_policy: always_ask`.